**Which Model Context Protocol revision is current?**

A developer building a Model Context Protocol (MCP) client or server needs to know which revision of the specification is ready for use, as opposed to a Draft that is still in progress or a Final revision from the past. MCP labels that revision Current, and it may still gain backwards compatible changes. The protocol version holding the Current label is `2026-07-28`.